The Chat SDK × Claude Managed Agents quickstart streams two things to the browser during a research turn. For the reply, it holds the Managed Agents session event stream open with `event_deltas` token previews, which are always on, and passes each fragment through `thread.post()` onto the same held HTTP response, so the answer types itself out. For progress, a separate server-sent events (SSE) stream at `/api/activity`, fed by `TurnHooks.activity`, carries the tool calls and thinking that the page shows as a live feed. The analyst behind both is an Opus agent with web search and fetch.